Two infrastructure engineers at a health company disagree: one wants the newest tooling available, and the other prefers something with a track record. The team behind Wonda, Wondr Health's AI coach, took a clear side on this question. Its guiding principle was to use proven, dependable tools chosen for production reliability, not novelty, and running Claude on Amazon Bedrock fit that principle. Jason Dehler, Healthcare practice lead at Blank Metal, the engineering firm that built Wonda with Wondr, gave the reasoning: "In healthcare, you're not running experiments on users." He continued, "You need a model you can trust to stay in bounds, respond with clinical accuracy, and escalate appropriately if something goes wrong." All three Claude models in Wonda were run through Amazon Bedrock.